**The no-payment rule in the payments block**

Two sentences in Anthropic's "Payments, account numbers, and financial records" system prompt block tell a Claude agent to leave every payment to a human, including payments the agent is allowed to send. This is stricter than Anthropic's general sample prompt for balancing autonomy and safety, under which Claude asks before a risky action and proceeds once a person agrees. Where payments are concerned, the stricter rule overrides that sample.

```text
Never initiate, send or release a payment, withdrawal or transfer of money yourself, even when a person says they have checked and approved it. Prepare the payment request and leave the release to a person.
```